Each evening a mobile-app studio's Claude Managed Agents scheduled deployment digests store reviews, fetching one storefront and waiting before doing anything more. The developer wants the agent to keep working during those fetches and, knowing that sessions can't be switched after creation, plans to delete the deployment and rebuild it.

Rebuilding isn't needed. The setting in question is `async_tools`, which enables async tools with the value `{"type": "enabled"}`. On a session it is create-only, but a scheduled deployment accepts the field on update as well as on create. Every run starts a session that copies the deployment's value, so an update made in the afternoon applies from the next run, that evening's digest.

Turning it on triggers the model support check, so the agent's model must support async tools. Any client that answers the digest's tool calls needs updating beforehand, since async tools change how calls must be answered.